**Memo to a budget owner: why the newer Claude Fable models cost less to run**

Prices below are per MTok (million tokens) on Claude Platform.

| Item | Claude Fable 5 | Claude Fable 5.1 | Claude Fable 5.2 |
|---|---|---|---|
| Input / output | $10 / $50 | $10 / $50 | $8 / $40 |
| Cache read | $1 | $0.25 | $0.20 |

Claude Mythos 5, 5.1 and 5.2, which are limited to verified organizations, are priced like the Fable model with the same version number.

Suppose a service uses 20 MTok of uncached input, 2 MTok of output and 400 MTok of cache reads (reuse of a stored prompt prefix) each month. Before cache writes, the totals are:

- Claude Fable 5: $200 + $100 + $400 = $700
- Claude Fable 5.1: $200 + $100 + $100 = $400
- Claude Fable 5.2: $160 + $80 + $80 = $320

The read rate is 0.025x the input price on both Claude Fable 5.1 and Claude Fable 5.2. Writing to the cache on Claude Fable 5.2 adds $10 per MTok for 5-minute caching or $16 for 1-hour caching. Batch input and output are billed at $4 / $20 on Claude Fable 5.2 and $5 / $25 on Claude Fable 5.1.

The step from Claude Fable 5 to Claude Fable 5.1 left the per-token price alone while improving long-running agentic coding, multistep research, vision, long-context retrieval, computer use, and work with documents, spreadsheets and slides.

Ask one question before approving Fable spend: was Claude Opus 5.6 tried first? It is the starting point for most workloads, and Claude Fable 5.2 is justified when evals at higher effort still fall short.